# How to Find Which Rate Limits a Workspace Inherits, Using the Anthropic Terraform Provider

A workspace's value for a limiter type, such as `input_tokens_per_minute_cache_aware`, is either an override stored for that workspace or the value set for the organization. The `anthropic_workspace_rate_limits` data source in the Anthropic Terraform provider reports which case applies. The provider is beta pre-release software, and breaking changes may require updates to a configuration.

**1. Request inherited values.** The argument `workspace_id` is required. Set `include_inherited` to `true` as well, because limits taken from the organization are left out of the result otherwise. The setting also brings in groups that have no workspace-level override.

```hcl
data "anthropic_workspace_rate_limits" "example" {
  workspace_id      = "<workspace ID>"
  include_inherited = true
  group_type        = "model_group"
}
```

The optional `group_type` filter accepts `"batch"`, `"files"`, `"model_group"`, `"skills"`, `"token_count"` or `"web_search"`.

**2. Open the limits of each entry.** Every element of `items` describes one rate-limit group, and its `limits` list holds the workspace's limiter values for that group.

**3. Read the origin of each value.** Look at `items.limits.source`, a read-only object whose attributes are `workspace` and `organization`.

A limit marked by `items.limits.source.organization`, which is always `organization`, has no override stored at the workspace level. The organization's number is in effect, so `value` and `org_limit` are equal. These are the inherited limits.

When the marker is `items.limits.source.workspace`, always `workspace`, the limiter has a stored workspace-level override, and `value` holds it.

**4. Compare overrides with the organization.** For an overridden limiter, `org_limit` gives the organization-level value of the same type. It is `null` if the organization has configured none.